Six colors and four model values are open to an author writing a plugin agent file at `agents/agent-name.md`. The colors `red`, `magenta`, `yellow`, `green`, `cyan` and `blue` go in the `color` field, and `haiku`, `opus`, `sonnet` or `inherit` goes in the `model` field.

```markdown
model: inherit
color: blue
```

Neither field can be omitted, since the component schemas of Anthropic's create-cowork-plugin skill (anthropics/knowledge-work-plugins) mark both as required.